**The database is down, yet some developers keep working**

During an incident at an online retailer, the on-call engineer, Wei, notices something odd. The database behind the company's Claude apps gateway is unreachable, a new hire cannot sign in, and other developers are still getting answers in Claude Code.

This is how the gateway behaves when Postgres, its state store, goes down. The gateway process can still serve inference to signed-in developers, because their bearer tokens validate locally with the JWT secret and session refreshes don't touch the store. New sign-ins fail until Postgres recovers, since the device flow and its rate-limit counters live in Postgres.

Whether signed-in developers really keep working depends on how the orchestrator handles readiness. By default `/readyz` reports not-ready once Postgres is unreachable, so a setup that sends traffic only to ready replicas cuts everyone off. Wei tells the new hire to retry after recovery.